A Ruby app for a hot-air balloon company shows dispatchers Claude's first weather check, then lets the rest of the exchange play out. The developer wonders whether the app must add that first turn to the history itself.

The Ruby SDK's tool runner (beta) for the Claude API supports this stepwise flow. `runner.next_message` advances one turn, and by the time it returns, that turn's assistant message and tool result are already in `runner.params[:messages]`. `runner.run_until_finished` completes the loop. Here `GetWeather` is the app's own tool:

```ruby
runner = client.beta.messages.tool_runner(
  model: Anthropic::Model::CLAUDE_OPUS_5_6,
  max_tokens: 1024,
  max_iterations: 10,
  tools: [GetWeather.new],
  messages: [{role: "user", content: "What's the weather in San Francisco?"}]
)

message = runner.next_message
puts message.content

runner.run_until_finished
```